To work in a way that is more connected, more efficient, and more locally led, three NGOs have joined in a shared effort, according to Nayid Orozco, the manager responsible for Prosper Global's Claude deployment. Orozco called them leading NGOs and named them as Save the Children, CARE, and Prosper Global itself. Their collaboration is called the Impact Alliance.